**Missing sandboxes on a locally configured Claude Desktop device**

Suppose a device gets its Claude Desktop configuration from the local configuration file and from nowhere else, and shell commands in its Code sessions run with neither the network sandbox nor the filesystem sandbox. The setting to inspect is `allowedEgressHosts`. Both sandboxes can stay off on such a device if that setting has no value at all, or if it has entries but all of them are objects.